At the point of inviting staff to Claude, a nonprofit admin can send a short note supplied by Anthropic for that moment. The note comes together with an account of the rollout, which Anthropic describes as needing a few steps. Admins find both in "Claude for Nonprofits: An Admin's Guide to Data Handling and AI Policy", a webinar offered on demand.